`access` controls what an agent may do with a memory store (public beta, text documents persisting across sessions) attached to a Claude Managed Agents session. The default, `"read_write"`, lets the agent create, edit and delete files under the mount. The alternative is `"read_only"`. Cloud sandboxes enforce it at the filesystem level. Self-hosted sandboxes enforce it only through the worker's `write` and `edit` tools and the upload path, so `bash` can still alter the local copy.

```python
# An entry in the session's resources list (Python); store is an existing memory store
{"type": "memory_store", "memory_store_id": store.id, "access": "read_only"}
```